**To configure individual tools in `computer_toolset_20260801`, I use the same names that show up in the tool calls, correct?**

Correct. The object for this is `BetaComputerToolsetConfigs`, which the Claude API's beta Messages reference defines as the per-member configuration for `computer_toolset_20260801`. A member is one tool inside the toolset, such as `zoom` or `wait`. The object has one optional field per member tool, and each field is keyed by the member's name. That key is the same name the member's `tool_use` blocks carry: a tool whose calls arrive with `name: "zoom"` is configured under the key `zoom`.